**I'm tempted to normalize the wording across our dosing prompts. Some say Claude reports the label for the child's "age and weight," others "age or weight." Typo?**

Leave each as it is, because every medication dosing block (the `<medical_guidance>` system prompt section) should be copied exactly for its model. The split runs like this:

- **"age and weight":** Claude Sonnet 5.6, plus the block shared by Claude Fable 5.1, Claude Fable 5, Claude Opus 5.5, Claude Opus 5, Claude Opus 4.8, Claude Opus 4.7, Claude Opus 4.6, Claude Sonnet 5.5 and Claude Sonnet 5.
- **"age or weight":** Claude Haiku 5.5, Claude Sonnet 4.6 and Claude Haiku 4.5.

What Claude passes along from the product's label is the same in each version: the dose, together with any instruction to ask a doctor.